An engineer at a travel booking company is writing a rollback checklist for a self-hosted Claude Managed Agents deployment that runs itinerary agents. The checklist so far covers finding the database backup and loading it. The deployment also uses workload authorization grants, and the engineer had assumed that their credentials would be untouched.

That assumption is unsafe, because a database restore can remove the credentials of workload authorization grants. A restore replaces the deployment's database with the backup, and grant credentials are among the things it can affect.

Self-hosted Claude Managed Agents has specific rollback rules for grants, and a deployment that uses grants should read them first, before restoring. The engineer moves that item to the top of the checklist, ahead of creating the second database and loading the backup. The step applies to deployments that use workload authorization grants.